Latency, cost and error rate improve as they fall, so an eval display that treats higher values as better, through its layout or colour scale, misleads the reader at first glance. A second flaw to watch for is an overlong axis value such as `6.838607594936709`, which reveals an absent formatter. Both are checked on the Summary chart of the full report viewer in the claude-api skill.